To stop Anthropic from reverting an automatically raised per-user spend limit for a Claude Enterprise member, the limit has to be changed to a different amount before the revert happens, in claude.ai or through the Spend Limits API. Writing the identical amount changes nothing: the raise stays and the revert still comes. A different amount ends the raise permanently, and restoring the raised figure afterward does not bring the revert back, though a later period's automatic approval can begin a new raise on that limit. An ended raise shows as `null` in the `auto_raise` field of `SpendLimit`.